Checking two version numbers comes before building an approval-aware Python client for Claude Managed Agents. The interpreter has to be Python 3.11 or newer, and the SDK has to be a release that includes permission policies on custom tools. Those policies arrived in `anthropic` 2.19.0, so nothing older qualifies. Both minimums belong to the reference custom tool loop, the async pattern meant for clients that real users depend on when a call can need approval or take over 325 seconds.